**Q: Suppose the change I want to a creator's photo seems too large for an edit. Does Claude, using the QuickDesign skill, just switch to generating a new image?**

Not immediately. The avatar reference in the QuickDesign skill (quickdesign plugin, anthropics/claude-plugins-community) adds a check before Claude writes a compose-style prompt, the kind that has `nano-banana-2` render a fresh frame. When the reason for composing is that the change feels too big to edit, Claude should ask whether a fresh frame is really needed, or whether the change could be broken into smaller edits across the video's segments. According to the reference, edits keep the photo's lighting, grain and phone-selfie quality, while a fresh render loses them.